A university research lab gave its student projects their own Claude API workspace. Tomás, who runs the lab's computing, wants to adjust how much traffic that workspace may send during exam weeks and remove the adjustment afterward.

Both steps go through one Claude API endpoint, Set Workspace Rate Limits. It sets or clears rate-limit overrides for one rate-limit group in a workspace:

```
POST /v1/organizations/workspaces/{workspace_id}/rate_limits/{rate_limit_id}
```

Tomás fills in two path values: `workspace_id` for the student workspace and `rate_limit_id` for the limit he is changing. Each call covers a single rate-limit group. When exams begin, he uses this POST to set the override, and when they end, he uses the same endpoint to clear it. To review the workspace's limits, he can call `GET /v1/organizations/workspaces/{workspace_id}/rate_limits`.